The Owner of a Claude Enterprise MCP tunnel holds off revoking any certificate, checks the tokens anyway, and contacts the Anthropic account team in one situation. A running proxy might still serve an old or new certificate authority (CA), its fingerprint isn't in your records, and it arises from a lost CA, a failed, unfinished or reversed replacement, or a once-connected install that prints nothing or a fingerprint absent from **Certificates**. All three must be true, and the CA then explains one certificate. The step is **Allow for a CA that you have no record of**.